**Large background tool results go to a file**

Mei maintains an MCP server, an external tool provider for Claude Code, whose export tool runs in the background and returns long reports. A colleague noticed that an 80,000-character report was written to a file instead of landing whole in the conversation, and asked whether something had broken.

Nothing had. Claude Code 2.1.346 (December 11, 2026) changed results of background MCP tools over 50,000 characters to be saved to a file. The purpose is to use less context, the limited space that holds the conversation for the model.

If Mei decides that her reports belong in the conversation, her tool can raise the limit with `anthropic/maxResultSizeChars`. It is the tool that raises it, so the change belongs in her server. The trade-off is that larger results take more context. The 50,000-character threshold was stated for background MCP tools.